**Using the Claude API through a Google Cloud project**

A team may want Anthropic to run the Claude API while access goes through its Google Cloud project, with Google Cloud handling credentials, IAM permissions, and Marketplace billing. The offering built for this is Claude Models on Google Cloud (Anthropic managed). From Claude Code, getting started takes a Google Cloud sign-in plus three environment variables. People who work in the Claude Desktop app's **Code** tab can reach the same offering by following a separate setup for Claude Desktop.